**Q:** So I've got a `JsonField<String>` from `_id()` in the Anthropic Java SDK. I assumed the generic type guarantees a string inside. If it doesn't, how do I find out what I got?

**A:** The type parameter reflects the documented type, and the raw value may be something else. Call `asString()`, which returns an `Optional<String>`, to check whether the value arrived as a string. `asNumber()` and `asBoolean()` exist as well. When the value doesn't have the documented type, you can try deserializing it into a class of your own through `asUnknown()` and `convert(...)`:

```java
import java.util.Optional;
import com.anthropic.core.JsonField;

JsonField<String> id = client.messages().create(params)._id();

Optional<String> text = id.asString();
Optional<MyClass> custom = id.asUnknown().map(value -> value.convert(MyClass.class));
```

`MyClass` here stands for whatever custom type you define.